# Ticket: "Can we see model usage per employee?"

**Request.** Finance wants model usage from our self-hosted Claude Managed Agents server broken down by agent and by person. Calls go through our own model gateway (`inference.provider: gateway`, `format: anthropic-messages`). Can `metadata.user_id` do this?

**Answer.** It can't. `inference.metadata.user_id` (`CMA_INFERENCE__METADATA__USER_ID`) holds one identifier for the whole server, sent as `metadata.user_id` on every model call and printed in the startup log. Unset, it becomes the label `cma-server`. It applies to `anthropic`, `foundry`, and a `gateway` in our format. There is no off switch, so the gateway must accept the field or all model calls fail.

Values that vary per call come from `inference.headers`, the map of request headers added to each model call. A value written as `{ from: <source> }` is filled in by the server:

```yaml
inference:
  headers:
    x-billing-agent: { from: agent_id }
    x-billing-env: { from: environment_id }
    x-billing-person: { from: creator_subject }
    x-billing-idp: { from: creator_issuer }
```

- `agent_id` is the session's agent. A subagent's calls carry that same ID.
- `environment_id` is the session's environment. For finer detail, `session_id` identifies the session and `request_id` the single model call.
- `creator_subject` is the single sign-on subject of whoever created the session, and `creator_issuer` is the `issuer_url` of that person's identity provider. Sessions created with the server API key report `server` and `cma`.

**Conditions on the two creator headers.** They exist for metering at our gateway and shouldn't be used to grant access. The server leaves them out when it calls an inference provider's own hostname. Because a subject may be an email address, the gateway should record both headers and then remove them before forwarding the call.